**Restricting modes, reads, models, and effort in Claude Code**

Several limits for Claude Code can be set in the JSON on the Enterprise Admin Console's **Claude Code** page, each with a required kind of value. Blocking bypass permissions mode or Auto mode takes the string `"disable"` in `permissions.disableBypassPermissionsMode` or `permissions.disableAutoMode`. Blocking reads outside the working directories takes `true` in `permissions.blockReadsOutsideWorkingDirectories`. Rules that deny a call or make Claude Code ask are lists under `permissions.deny` and `permissions.ask`. Models to deny are listed in `deniedModels`, and a ceiling on effort is an effort level in `maxEffortLevel`.

```json
{ "permissions": { "disableAutoMode": "disable" } }
```